To work out which permission a plugin-management call needs in Claude Enterprise, look at its verb. Removing an installation setting is a `DELETE` and uploading a version is a `POST`, so both accept `write:plugins`. Fetching a version history is a `GET`, so it accepts `read:plugins`. This is how the Plugins API assigns scopes to an Enterprise Admin API key. It has exceptions, since some endpoints take other scopes as well (marketplace validation, a `POST`, is also granted by `read:plugins`) and two more scopes allow reading.